A status screen at a fitness-studio chain shows "not ready yet" for two different failures in its plugin pipeline, and engineers keep asking whether to wait or start over.

The Plugins API for Claude Enterprise organizations separates the two with `error.details.error_code`. `scan_pending` comes with `409` and means the version's `content_scan` still reads `processing`. The same request should be retried once the scan finishes.

`registration_pending` comes with `503` and answers an upload. The files were stored, but the plugin's skills could not yet be made available to members. Because the files are already there, the pipeline should not treat this as an ordinary temporary failure and resend automatically; the Plugins API troubleshooting guide covers the next steps.

Clearer labels for the screen are "scan running, will retry" and "stored, skills not yet available".